# Reference card: files and commands for `runc` in self-hosted Claude Managed Agents

Use these on Kubernetes clusters outside Google Kubernetes Engine (GKE) whose nodes can run neither gVisor nor Kata. With `runc`, the standard container runtime, agents' commands share the node's kernel. Label and taint the sandbox nodes before using this card.

**`runc.yaml`** defines the RuntimeClass, which selects the runtime and nodes for sandbox pods. Create it with `kubectl apply -f runc.yaml`. Leave `scheduling` in place; if it is missing, sandboxes can run alongside your other workloads.

```yaml
apiVersion: node.k8s.io/v1
kind: RuntimeClass
metadata:
  name: runc
handler: runc
scheduling:
  nodeSelector:
    cma.anthropic.com/sandbox-node: "true"
  tolerations:
    - key: cma.anthropic.com/sandbox-node
      operator: Equal
      value: "true"
      effect: NoSchedule
```

**`cma-values.yaml`** is the sandbox values file, and it names the class once the class exists. Without `create: false`, nothing stops the chart on Amazon EKS from creating a class of its own.

```yaml
runtimeClass:
  name: runc
  create: false
```

**The Helm command** runs from the top directory of the archive for your server's release. For a first install, write `install` where it says `upgrade`. On an existing Amazon EKS install, the command removes the `gvisor` class, so finish with the sessions on that class before you run it.

```bash
helm upgrade cma kubernetes/chart --namespace cma -f cma-values.yaml --wait
```

**The checks** come after you run a session, which starts a sandbox. One lists the RuntimeClass and the other lists the sandbox pods with their runtime and node.

```bash
kubectl get runtimeclass runc
kubectl -n cma get pods -l anthropic.com/role=sandbox \
  -o custom-columns=NAME:.metadata.name,RUNTIME:.spec.runtimeClassName,NODE:.spec.nodeName
```